**Are the Java and Go SDKs for the Claude API official, and are they still alpha? A blog post I found says so.**

Both are official Anthropic SDKs, and both are stable now. The post probably dates from their debut on December 17, 2024, when the two were released in alpha.

The Java SDK moved to beta on January 31, 2025, and reached its first stable release on March 31, 2025. The Go SDK went from alpha to beta on March 31, 2025, and had its first stable release on May 22, 2025. The code lives at github.com/anthropics/anthropic-sdk-java for Java and github.com/anthropics/anthropic-sdk-go for Go.